"How much smaller did it actually get?" asks the product manager of a conference-planning assistant whose organizer chats are condensed automatically. The developer has been estimating from character counts.

One token counting call gives both figures. Send the beta header and the edit for threshold compaction, the beta Messages API feature that replaces older context with a summary in a `compaction` block. Using the Python SDK:

```python
count_response = client.beta.messages.count_tokens(
    betas=["compact-2026-01-12"],
    model="claude-opus-5-6",
    messages=messages,
    context_management={"edits": [{"type": "compact_20260112"}]},
)

current = count_response.input_tokens
original = count_response.context_management.original_input_tokens
print(f"{original} -> {current}")
```

The current count is in `input_tokens`, and the original count sits one level deeper, in `context_management.original_input_tokens`. The endpoint only applies `compaction` blocks already present in `messages` and starts no new compaction, so the comparison reflects earlier summaries.